Three colleagues at an architecture studio are on a call about a client presentation. One keeps saying "this part over here," and the other two can't tell which part of the plan she means. Until now they have traded screenshots to stay aligned.

Claude Whiteboards removes that workaround. It is a shared board that a team and Claude work on together, in beta on Pro, Max, Ultra, Team, and Enterprise plans. Everyone on a board works on it live, and everyone can rearrange what's there, so all three can reorder the presentation's sections during the call.

To see what a teammate is looking at, you follow them around the board. The two confused colleagues follow the speaker and see the area she is describing. People are brought onto a board by opening it and clicking "Share."